Having transcripts delivered, instead of calling Anthropic repeatedly to fetch them, takes an endpoint that does two things. It saves each transcript on arrival, and it always returns `allow`, so its verdicts never block a user. The direction is the reverse of the Compliance API, which the organization polls: here Anthropic calls the organization's AI security server. This pattern, real-time transcript archival, is a use of Inference hooks, available to Claude Enterprise organizations.